To judge how a particular Hyperliquid wallet has traded, a user may want its profit and loss (PnL), its win rate, its biggest wins and losses, and its drawdown. Claude can be asked for such a profile of any wallet on Hyperliquid once the user has connected Coinversa Pulse, a plugin in the Claude marketplace whose listing names those measures.